Meeting the intelligence, reliability and security standards of its largest customers while offering more enterprise-grade AI is one benefit Zoom attributes to deploying Claude models. Another is speed: working with Anthropic and other LLMs (large language models) in Zoom's multi-model "federated approach" let the company keep innovating rapidly and answer feature requests quickly, "which really differentiates us in the market." Both claims come from Zoom Product Manager Will Siegelin, quoted in Anthropic's case study on Zoom.